Suppose GitHub Actions deploys from the main branch of `my-org/my-repo` should act as a Claude Platform service account. Workload Identity Federation (WIF) expresses this as a federation rule: `match` holds the subject prefix for that branch plus a `repository_owner` claim, and `target` names the service account. Scope, workspace and token lifetime go in the same request. With an `org:admin` OAuth token, the Anthropic Python SDK method to call is `client.organization.federation.rules.create`:

```python
client = anthropic.Anthropic()

rule = client.organization.federation.rules.create(
    name="gha-deploy",
    issuer_id="fdis_01ABCDEFabcdef0123456789XY",
    match={
        "subject_prefix": "repo:my-org/my-repo:ref:refs/heads/main",
        "claims": {"repository_owner": "my-org"},
    },
    target={
        "type": "service_account",
        "service_account_id": "svac_01ABCDEFabcdef0123456789XY",
    },
    workspace_id="wrkspc_01JwQvzr7rXLA5AGx3HKfFUJ",
    oauth_scope="workspace:developer",
    token_lifetime_seconds=600,
)
```